**Q: I run IT and handle our Slack apps, but I'm not an Owner in our Claude org. Can I lock down where Claude Tag works?**

Probably not by default. Most of the controls that restrict where Claude Tag operates in Slack require the Owner role in your Claude organization. Channel managers and channel members can take certain actions, but the bulk of the restrictions sit with Owners.

If your organization is on the Enterprise plan, there is another route: an Owner can delegate many of these controls through the **Claude Tag Admin** permission. Ask an Owner to grant it to you. The delegation covers many of the controls, so expect that some changes may still need an Owner.